Elation Health is a clinical electronic health record (EHR) and billing platform built for primary care. According to Anthropic's customer story about the company, it has more than 46,000 clinical users, who care for 24 million patients across 50 states. Elation Health delivers AI-native solutions for three kinds of customer: independent practices, direct primary care and concierge clinics, and primary-care-led enterprises.